**Will every run happen on time?**

On a self-hosted Claude Managed Agents server, a run can be late, and a run can be skipped. There are also additional restrictions on what the deployment behind those runs can use. Review both points if your application relies on timing, because they are the extra limits that apply to scheduled deployments on your own server compared with the hosted service.